A new postdoc hears that colleagues get full study comparisons from Claude. She opens a chat and asks how her lab's two efficacy studies differ, but she has never linked Claude to the system where those studies are recorded.

That link is the missing piece. The preclinical study analysis workflow requires Claude to be connected to the user's research data management system, meaning the platform that stores the lab's notebooks and study records. Benchling is one such system, and other platforms can fill the role too.

Her lab uses Benchling, so she needs the Benchling connector. In Claude on the web she goes to Customize → Connectors, connects Benchling, and signs in with her Benchling account. Claude can then reach her electronic lab notebooks, experimental protocols, and study data, and she can ask for the comparison again.